A UX designer is sketching a ticket-buying flow and needs a working reference for what a fan sees between picking a show and paying. The storefront of ACME Tickets, the entertainment demo in the anthropics/commerce-agents repository, covers that stretch. It maps the room, so the buyer can see where each tier sits. It itemizes the all-in price, showing what the total is made of. It holds tickets on a server timer while the buyer decides, and it stages checkout. The waitlist, the wallet and ticket transfers are on the page as well. The designer can walk through the flow with the demo's sample prompts, which ask for seated tiers at The Headliner's Friday show, then for a breakdown of the lower bowl price, and end with "OK, hold two lower bowl tickets for me while I find my card."